**On-Call Kit timeline: from a fresh clone to graduation**

Anthropic's On-Call Kit (anthropics/oncall-kit) reaches live use in this order.

**First session.** When Claude first opens a session in a fresh clone with no `STACK.md`, it introduces itself, lays out the five setup phases and offers to start. The kit has no install-time triggers by design, so nothing runs, probes or connects without an explicit yes.

**Setup starts.** Someone says `@Claude run the oncall-setup skill` in the Slack incident channel, or types the same in a Claude Code session opened in the repo. A human signs off each phase before the next one begins, and nothing activates until the last phase.

**Files appear.** Setup generates `STACK.md` (the capability-to-connector map), `ONCALL.md` (standing policy: paging criteria, routing, severity), `lessons.md` (the living incident log), `paging-log.md` and `alert-coverage.md` at the repository root, along with `eval/replay-results.md`.

**Shadow mode.** For the first stretch, Claude's diagnoses go to a separate review channel while humans handle incidents exactly as before. The team can grade the output without depending on it.

**Graduation.** Clearing the accuracy bar in `eval/replay.md` ends shadow mode. A fixed number of weeks does not.

**Ongoing measurement.** The same `eval/replay.md` file defines two levels of checking. For each incident, the diagnosis must carry evidence links, the human cross-examines it, and within the hour the metrics either return to baseline or they don't. For each playbook, the team replays held-out historical incidents and grades the results. Agreement rate, time-to-first-response and escalation rate are tracked over time, and the replay is re-run after any substantial playbook change.